Server-side fallback bills two kinds of attempt without conditions. The first is the attempt that answered the request. The second is an attempt in which a model started its output and then declined partway through. For that second kind, the charge includes output that a non-streaming response omits, so the caller pays for text absent from the returned message. The feature is a Claude API beta that reruns refused requests on another model.